# Decision Guide: Exposing a Workflow API Through an MCP Server

A Model Context Protocol (MCP) server often abstracts an existing workflow-based API. SEP-1686, the tasks proposal created on 2025-10-20, names AWS Step Functions, Workflows for Google Cloud and APIs representing CI/CD pipelines as cases where tasks are particularly relevant. It discusses three designs.

| Design | How it works | Limitation |
| - | - | - |
| One wrapping tool call | A single call polls the workflow API for the result | The server exists only to poll other systems |
| Split tools | Separate start, status and result tools share a tracking token | Polling is left to the agent |
| Tasks | The task primitive augments the request | The server must support the primitive |

**One wrapping call** is an option when active task polling is not needed. SEP-1686 regards its implementation cost as undesirable.

**Split tools** turn `long_running_tool` into `start_long_running_tool`, `get_long_running_tool_status(token)` and `get_long_running_tool_result(token)`. The first begins the work and hands back a token such as a job ID, the second reports current status, and the third returns the result if one is available.

**Tasks** are designed to add "call-now, fetch-later" execution to other requests, including tool calls, and are intended to apply across all requests.

Duration affects the fit. SEP-1686 supports concurrent, pollable tool calls for operations that run in the range of a few minutes. Analyses on the order of hours would ideally use some form of push notification so that agents are not blocked. For that case, the proposal provides only a framework that could be extended to support it.